A consultant wants to forward a forecast to a client and still show which figures were published and which were estimated, without bracketed working notes cluttering the text. The report style guide of the clinical-trial-forecast skill, in Anthropic's anthropics/life-sciences GitHub repository, bans machine shorthand in prose. That covers `[derived: …]`, `[estimate]` and `[reported: …]` tags, arrows or slashes doing the work of words, and self-audit lines such as "Verified: …". Provenance, meaning where a number came from, is given in words instead: "reported in the trial's primary paper" or "our estimate". The checks for misread numbers happen in the verification pass. If something is found wrong there, it is fixed or dropped and never annotated, so the guide leaves no audit remarks in the prose that the client reads.